Fatima's startup is on Google Cloud, and she is building a small tool that shows how a tutoring agent's notes about lesson plans have changed. She has a project name, a workspace ID and a store ID, and has to work out where each one belongs.

All three go in the URL path. On Google Cloud (Anthropic managed), the beta List Memory Versions endpoint, which returns a memory store's version history, is called with GET at:

```
https://claude.googleapis.com/v1/projects/$ANTHROPIC_GOOGLE_CLOUD_PROJECT/locations/global/workspaces/$ANTHROPIC_GOOGLE_CLOUD_WORKSPACE_ID/invoke/v1/memory_stores/$MEMORY_STORE_ID/memory_versions
```

The host is `claude.googleapis.com`. The project follows `projects/`, the location segment is `global`, and the workspace ID follows `workspaces/`. After `/invoke` comes the same path that the Claude API uses, `/v1/memory_stores/{memory_store_id}/memory_versions`, with her `memstore_...` ID. She also sends `anthropic-version: 2026-10-21`, `anthropic-beta: agent-memory-2026-07-22` and a bearer token.